# How to Debug an Unclear Bug with Competing Hypotheses in Claude Code

Use this method when you don't know a bug's root cause. It relies on agent teams, an experimental Claude Code feature in which a lead session coordinates independent teammates.

1. **Enable the feature.** Set `CLAUDE_CODE_EXPERIMENTAL_AGENT_TEAMS=1` in settings.json or your environment.

2. **Confirm that the problem justifies a team.** Token usage is significantly higher than in one session and rises with each active teammate. Research-style work usually repays that cost, while a routine task is cheaper in a single session.

3. **State the symptom in the instruction.** Each teammate starts in its own context window with CLAUDE.md, MCP servers, skills, and the spawn prompt from the lead. Your earlier conversation with the lead is not passed along.

4. **Ask for a debate.**

```text
Users report the app exits after one message instead of staying connected.
Spawn 5 agent teammates to investigate different hypotheses. Have them talk to
each other to try to disprove each other's theories, like a scientific
debate. Update the findings doc with whatever consensus emerges.
```

5. **Let the teammates coordinate.** Their messages reach recipients automatically. Each message goes to one named teammate, so a teammate that challenges all four peers sends four messages. Agents that have the Task tools can also follow task status and claim open work on the shared task list.

## Why the debate works

Sequential investigation suffers from anchoring: after one theory has been explored, later work is biased toward it, and a single agent tends to stop at the first plausible explanation. Giving every teammate the job of attacking the other theories makes the one left standing much more likely to be the actual root cause.